The Voiceflow plugin for Claude lists six skills, each a named component aimed at a kind of Voiceflow task. They are voiceflow, voiceflow-build, voiceflow-debug, voiceflow-environments, voiceflow-evaluations and voiceflow-functions. The first carries only the product's name, and the other five add a suffix for their area of work. All six appear on the plugin's page in the Claude plugin marketplace on claude.com, each with a short description.